**Cleanup job leftovers: a pile of 404s and 409s. Same treatment?**

Handle them differently. When a Claude Compliance API 404 Not Found message names a resource, that resource was usually deleted or never existed, so remove it from your queue. "Usually" matters here, as some 404s mean something else, so don't assume every one marks a vanished item. A 409 Conflict means the request clashes with the resource's current state. Resolve the conflict first, for example by detaching child resources, and retry afterward. In practice, 404s that name a resource mostly leave the queue, while the 409 items wait for a corrective step before another attempt.